If the Harness Changes panel of a `/claude-api build-eval` report shows no diff view for variant `v1` or `v2` of a Claude app, the report builder found no patch in that variant's directory. It expects the edits to the harness files in unified diff format, with paths matching the user's real source files. Every non-baseline variant supplies this under the filename `change.patch`.